A construction project coordinator keeps meeting notes in a text file and tasks in a CSV tracker. Each Friday he reads the notes and types the changes into the tracker, and his hand-entered totals go stale as soon as a number moves.

Claude can consolidate the two. Through file creation, the feature that lets it build files directly, Claude combines information from different file types into a native Excel workbook with multiple sheets, live formulas and formatting. He shares the text file and the CSV and asks Claude to merge them into one Excel file.

The output opens directly in Excel and stays fully editable. Changing a value updates the calculations that depend on it, new data automatically inherits the formatting rules, and he can extend the analysis with additions of his own.